`aws-external-anthropic:CreateUserProfileEnrollmentUrl` maps to one route on Claude Platform on AWS, `POST /v1/user_profiles/{id}/enrollment_url`, and CloudTrail classifies it as a Data event. This IAM action stands apart from the two other `POST` actions for user profiles. `CreateUserProfile` authorizes `POST /v1/user_profiles`, and `UpdateUserProfile` authorizes `POST /v1/user_profiles/{id}`; neither of them covers the enrollment URL route.